**Q: New to Claude Platform. I keep hearing "data residency" as if it were one switch. What does it actually consist of?**

Data residency is a stable feature built from two independent settings, so there are really two switches.

*Inference geo* picks where the model itself runs. It works per request: you send the `inference_geo` parameter on a Messages API call, or rely on a default that is set for the workspace.

*Workspace geo* covers everything that sits around the model call. It determines where data is stored at rest and where endpoint processing takes place, for example image transcoding and code execution. You configure it for the workspace in the Claude Console.

Because neither setting depends on the other, choosing a value for one does not change the other.